**From capability to tool object in the beta Claude Messages API**

Each capability below maps to dated objects that the `tools` array of `POST /v1/messages` accepts, next to the custom `BetaTool`.

- Searching the web: `BetaWebSearchTool20250305`, `BetaWebSearchTool20260209`, `BetaWebSearchTool20260318`
- Fetching from the web: `BetaWebFetchTool20250910`, `BetaWebFetchTool20260209`, `BetaWebFetchTool20260309`, `BetaWebFetchTool20260318`
- Executing code: `BetaCodeExecutionTool20250522`, `BetaCodeExecutionTool20250825`, `BetaCodeExecutionTool20260120`, `BetaCodeExecutionTool20260521`
- Bash: `BetaToolBash20241022`, `BetaToolBash20250124`
- Editing text: `BetaToolTextEditor20241022`, `BetaToolTextEditor20250124`, `BetaToolTextEditor20250429`, `BetaToolTextEditor20250728`
- Using a computer: `BetaToolComputerUse20241022`, `BetaToolComputerUse20250124`, `BetaToolComputerUse20251124`
- Memory: `BetaMemoryTool20250818`

Memory is the only one of these seven with a single dated version.